Five thousand requests, 5,000,000 input tokens and 1,000,000 output tokens per minute is a Build tier maximum on the Claude API. The matching Start figures are 1,000, 2,000,000 and 400,000, and the Scale figures are 10,000, 10,000,000 and 2,000,000. Claude Haiku 4.5, Claude Sonnet 4.6, Claude Sonnet 5 and Claude Opus 5 each receive these limits separately. One more copy is pooled among Claude Opus 4.8, Opus 4.7, Opus 4.6 and Opus 4.5 (deprecated on the Claude API), the group called Claude Opus 4.x.